**Knowing when the upgraded cluster is ready**

After upgrading GKE so that it serves both Agent Sandbox APIs, you need a signal that the self-hosted Claude Managed Agents move to `v1beta1` can proceed. The signal is an error-free listing of four resource types at `v1beta1` in the `cma` namespace. If the first few minutes bring a `conversion webhook` error, run the listing again. The command is:

```bash
kubectl -n cma get sandboxes.v1beta1.agents.x-k8s.io,sandboxclaims.v1beta1.extensions.agents.x-k8s.io,sandboxtemplates.v1beta1.extensions.agents.x-k8s.io,sandboxwarmpools.v1beta1.extensions.agents.x-k8s.io
```